With the JSON body finished, the developer of an astronomy club's observing-log summarizer still has a blank where the `-H` lines of his `curl` command should be. He is signed in to the `ant` CLI with `ant auth login` and wants a known set of headers for the Claude API's Messages endpoint.

Anthropic's example request to `https://api.anthropic.com/v1/messages` with `ant` CLI credentials sends three. `Authorization: Bearer` carries the access token printed by `ant auth print-credentials --access-token`. The second is `anthropic-version: 2026-10-21`, and the third is `content-type: application/json` for the JSON body.

```bash
curl https://api.anthropic.com/v1/messages \
  -H "Authorization: Bearer $(ant auth print-credentials --access-token)" \
  -H "anthropic-version: 2026-10-21" \
  -H "content-type: application/json" \
  -d '{
    "model": "claude-opus-5-6",
    "max_tokens": 256,
    "messages": [{"role": "user", "content": "hi"}]
  }'
```

No `x-api-key` line appears among the three, since that header is only for API keys.